A technical writer named Tomas runs an agent that rewrites help articles in a shared folder. Before each request he copies the whole folder by hand, so that he can go back when an edit turns out badly.

The TypeScript Agent SDK can replace those copies. `rewindFiles(userMessageId, options?)`, a method of the `Query` object returned by `query()`, restores files to their state at the user message whose ID is passed in. It requires file checkpointing, which is the option `enableFileCheckpointing: true`. Passing `{ dryRun: true }` previews the changes first.

```typescript
import { query } from "@anthropic-ai/claude-agent-sdk";

const q = query({
  prompt: "Rewrite the setup article",
  options: { enableFileCheckpointing: true },
});

// userMessageId identifies the user message to return to
const preview = await q.rewindFiles(userMessageId, { dryRun: true });
await q.rewindFiles(userMessageId);
```

Tomas can inspect `preview`, a `RewindFilesResult`, before he makes the second call.